Next sprint's plan for a crop-forecasting product includes the line "enable daily AI review of agent sessions on both servers," estimated at ten minutes. The developer hasn't yet confirmed that both installations support it.

The feature meant is risk detection in self-hosted Claude Managed Agents, in which Claude reviews agents' sessions every day, sends alerts about high-risk behavior, and can pause risky agents automatically. Some servers can't run it. Before committing to the plan, the developer should check the risk detection availability details for each server. Where it is available, setup means choosing agents and running a first check, and connecting a mail server once enables alerts. Permission policies, credential vaults, and the egress gateway are separate controls that decide tool calls, keep credentials out of prompts and sandboxes, and limit reachable hosts.